**Validated tools with Pydantic on the Claude API (Python)**

In tool use, Claude answers a request by naming a tool and supplying input for it, and the application acts on that input. The Claude Cookbook recipe "Note-saving tool with Pydantic and Anthropic tool use", published April 12, 2024, shows how to make that exchange type-safe in Python. Its example is a client-side tool called `save_note`, and the input that Claude produces for it is checked against an expected schema written as Pydantic models.

Three models carry the schema. `Author` and `Note` describe what comes in from Claude, and `SaveNoteResponse` describes what the tool reports back.

```python
from pydantic import BaseModel, EmailStr, Field

class Author(BaseModel):
    name: str
    email: EmailStr

class Note(BaseModel):
    note: str
    author: Author
    tags: list[str] | None = None
    priority: int = Field(ge=1, le=5, default=3)
    is_public: bool = False

class SaveNoteResponse(BaseModel):
    success: bool
    message: str
```

Validation takes place when the raw input dictionary is turned into these models, which happens before the application's `save_note` function runs:

```python
def process_tool_call(tool_name, tool_input):
    if tool_name == "save_note":
        note = Note(
            note=tool_input["note"],
            author=Author(name=tool_input["author"]["name"], email=tool_input["author"]["email"]),
            priority=tool_input.get("priority", 3),
            is_public=tool_input.get("is_public", False),
        )
        save_note(note.note, note.author.model_dump(), note.priority, note.is_public)
        return SaveNoteResponse(success=True, message="Note saved successfully!")
```

The values handed to `save_note` come from the `Note` object and not directly from Claude's dictionary. The author is converted back to a dictionary with `model_dump()`. If Claude omits the optional fields, the handler falls back to a priority of 3 and to `is_public` False. According to the recipe, clear models used this way add an extra layer of reliability and safety when a chatbot acts on tool calls such as saving notes.